Granting a Claude Enterprise member the extra room they asked for involves two things: writing the higher per-user limit and closing out their pending request. Setting the limit directly through `POST /v1/organizations/spend_limits` accomplishes the first and leaves the request untransitioned. One call in the Spend Limits API handles both, writing the identical per-user row while resolving the request with approval. That call is `POST /v1/organizations/spend_limit_increase_requests/{id}/approve`, made with a key that has `write:spend_limits`.